**Both gateway pods are Ready and the logs look clean. Why does my team lead still want someone to call a tool before we announce the Claude Enterprise MCP tunnel?**

Your lead is asking for the only conclusive test. Ready pods and `relay authenticated` lines in the tunnel client's log confirm the connection, meaning Anthropic accepted the connect token. They say nothing about whether the tunnel domain is right or the server certificate is correct. A deployment can pass both checks and still have a wrong domain or a bad certificate. To rule those out, have a member of your organization sign in to one of the tunnel's connectors in claude.ai and ask Claude to use one of its tools, then look for that request in the log of the stack's proxy, `mcp-proxy`.